**I'm new to this and trying to figure out whether I can see Claude usage minute by minute, or if it only comes as daily totals. Is finer detail possible?**

Finer detail is possible. The Usage and Cost Analytics API from Anthropic, released in beta on October 29, 2026, can split its token usage and cost results into time buckets of three sizes: daily, hourly, or per-minute. A bucket is a slice of time over which the results are reported, so per-minute buckets give you the narrowest view. Keep in mind that bucket size is separate from freshness: the data typically refreshes within 4 hours and can take up to 24, even when you ask for per-minute results.